Short sentences, no jargon and an enforced reading level target are what a routine letter to a law clinic's client must meet. The governing standards live in the clinic's config file at `~/.claude/plugins/config/claude-for-legal/legal-clinic/CLAUDE.md`. Applying them to each draft is the job of the plain-language check in the client-letter skill, which belongs to the legal-clinic plugin in Anthropic's claude-for-legal repository.